A developer is starting a new Ruby service that summarizes science articles for a newsletter, using Claude Fable 5.2 (`claude-fable-5-2`). She assumes that if the model declines an article, the Claude API will hand it to another model without being asked.

That doesn't happen unless she requests it. Refusal fallbacks, which retry a refused request on another model, are opt-in. Without them a refused request simply stops, with `stop_reason` set to `:refusal`. For that reason new `claude-fable-5-2` code should include the server-side `fallbacks` parameter by default. It is a beta feature, so in the Anthropic Ruby SDK it goes on the beta messages call with its beta header:

```ruby
response = client.beta.messages.create(
  model: :"claude-fable-5-2",
  max_tokens: 16000,
  fallbacks: [{model: "claude-opus-4-8"}],
  messages: [{ role: "user", content: article }],
  betas: ["server-side-fallback-2026-07-01"]
)
```